"Approve request 12345." is an example prompt for acting on a work request from inside Claude. Approval is one of several listed actions: requests can be viewed and rejected as well. A person can also follow their own submitted requests and keep watch on a team's work requests across projects. The Claude marketplace lists these capabilities for the Epiq Access plugin, which provides access to the Epiq Access platform.